**Q: I uploaded a logo while my Linked billing app was In review and the Claude Console never asked me to confirm. Did it save?**

It did. While a Linked billing app's status is **Testing**, **In review**, or **Not approved**, a logo change saves when you upload or remove the logo. Edits to the name or homepage (**Appearance** tab) or redirect URIs (**Settings** tab) save when you click **Save changes**. No dialog box asks for confirmation, and the status stays the same. This also covers a live app whose earlier change is in review.

Because your app is under review, the edit replaces what Anthropic reviews: it now evaluates the app with the new logo. Linked billing is in beta under Claude Platform OAuth.